Apple App Store subscriptions to Claude Pro, Max or Ultra cannot be upgraded to a Claude Team plan in place. The user has to cancel the iOS subscription through their Apple ID settings first and start the Team upgrade afterward. Any refund for the App Store subscription must be requested from Apple directly, at reportaproblem.apple.com, where refunds are granted at Apple's discretion.